**`GET /v1/compliance/activities` errors despite the permission**

*Granted `ListComplianceActivities` with `Resource: "*"` on Claude Platform on AWS. Still getting an error. Wrong action?*

The action is correct: `aws-external-anthropic:ListComplianceActivities` is what authorizes `GET /v1/compliance/activities`. Check whether the Compliance API has been set up for your organization, because the route responds with an error until that is done.

After setup, the call reads the Activity Feed of the Compliance API. That feed is the audit log for the whole organization, and access transparency events are among its contents.